At one trial site, a participant assigned to the new drug was handed the control treatment by mistake. The study coordinator needs to know which group that person counts in when the team measures whether the drug works.

Under the Intent-to-Treat (ITT) definition in Anthropic's clinical-trial-protocol skill (anthropics/life-sciences), the participant stays in the new-drug group. Section 9.3 of the generated protocol defines the ITT population as all randomized participants, analyzed according to their treatment assignment as randomized, regardless of the treatment actually received. Everyone who undergoes randomization is included, and there are no exclusions.

The skill makes ITT the primary population for efficacy analyses for two stated reasons: it is a conservative approach, and it preserves randomization. The coordinator therefore keeps the participant in the efficacy dataset under the arm that randomization originally assigned.